**Terminology decisions in the brand-review skill**

The brand-review skill belongs to the marketing plugin in Anthropic's knowledge-work-plugins repository on GitHub. It reviews marketing content against a brand's voice, style guidelines and messaging standards. Part of its reference material covers terminology management, meaning the decisions a brand makes about which words it uses. Three of those areas concern product names, technical vocabulary and the competition.

*Product and feature names.* The skill lists five things to settle: the official capitalization of each product name, when to write the full name and when shorthand will do, whether "the" goes before a product name, how versioning is handled in copy, and when trademark and registration symbols are required or left off.

*Industry jargon.* Here the skill calls for four pieces of work. The brand defines which technical terms its audience understands without explanation. It lists the jargon that should always be defined or replaced with plain language. It specifies which acronyms must be spelled out on first use. Finally, it keeps an audience-specific glossary for terms that mean different things to different readers.

*Competitor and category terms.* Four more decisions fall under this heading: how to refer to the product category, using the brand's preferred framing; whether competitors are named or described generically; which terms coined by competitors should be avoided; and what the brand's preferred differentiation language is.

One item in that last group comes with a stated reason. The skill advises staying away from terms that competitors have coined because repeating them reinforces the competitors' positioning.